Company name, enabled platforms and search depth are settings that Claude is told to look up when brand discovery starts in the Brand Voice plugin for Claude Cowork. This check comes ahead of validating platform coverage and confirming scope with the user. The `/brand-voice:discover-brand` command directs Claude to find these values in the file `.claude/brand-voice.local.md`.